**What does Anthropic's sales plugin connect to for researching competitors, and for tracking projects or tickets?**

Those are two separate categories in the sales plugin, which comes from Anthropic's knowledge-work-plugins repository, and each has one included server. For competitive intelligence, written `~~competitive intelligence` in the placeholder naming shared across plugins, the included server is Similarweb, and Crayon and Klue are other options. For the project tracker category, written `~~project tracker`, the included server is Atlassian (Jira), and Linear and Asana are other options. The skills refer to these categories rather than to products, so any connector in either category works.